To find out which organization setting changed in Claude, and from what value to what value, query the Compliance API activity feed with `GET /v1/compliance/activities` and read the before-and-after pairs it returns. The old value is in `previous_value`, the new one is in `current_value`, and the `type` field beside them identifies the setting. Code that parses these entries has to accept a missing or null value in either field. The entries make up the `updates` array of a `ClaudeOrganizationSettingsUpdated` activity.